**Finding out how an MCP working group is doing**

What has the group delivered so far, and what is blocked or escalated? How has its membership changed, what comes next, and which resources does it need? In the Model Context Protocol (MCP) project, each working group, a group that builds a concrete solution, answers these questions in one document that Core Maintainers may choose to discuss when they meet. That document is the working group's quarterly update.